**Q: I want to hand Claude a long job in Desktop's Code tab and then quit the app for the evening. I assumed that kills everything. Is there a way around it?**

Yes, start the session in a **Cloud** environment. Cloud sessions in the Code tab of Claude Desktop continue even if you close the app. They run on Anthropic-managed infrastructure by default, not on your computer.

Select the environment before sending the first message, since that choice determines where Claude executes. For a cloud session, you select repositories instead of a project folder. To reuse the same setup later, you can save it: select **New environment** in the environment selector and choose **Cloud** as the place where Claude runs.